Kenji wrote his team's model tests years ago as ordinary pytest files, and a teammate built a separate homemade harness for a second product. Before spending an afternoon on a tool for checking such tests, he wants to know whether it expects one particular testing library. Anthropic's eval-audit-and-sweep skill, found in the `rightmodel` folder of anthropics/cwc-workshops, does not tie itself to one. Its description states that it is applicable to any eval framework, and it lists custom harnesses, tau-bench, inspect-ai and pytest-based evals as examples, followed by "etc." The reason given is that the guidance is framework-agnostic. Both Kenji's pytest files and his teammate's custom harness fall within the kinds of eval that the skill names.